**AI Agents for GoHighLevel: what the plugin consists of**

AI Agents for GoHighLevel is a MakeBox plugin listed in the Claude plugin marketplace. Its subject is the chat, phone and studio AI agents that run in GoHighLevel. With the plugin, a user can see what those agents do, write clear instructions for them, set their hours, follow-ups and actions, and check the real answers they give. An agent is switched on only after the user says yes.

The plugin has two kinds of parts. The first is a connector named Makebox Ghl, which connects to `mcp.makebox.ai`. The second is a set of eight skills, each covering one type of job:

1. `create-ai-agent`
2. `more-gohighlevel-tools`
3. `review-agent-answers`
4. `set-agent-actions`
5. `set-agent-hours`
6. `show-ai-agents`
7. `switch-agent-mode`
8. `write-agent-instructions`

Seven of the eight deal with AI agents, while `more-gohighlevel-tools` handles the other parts of GoHighLevel.

The plugin's name is narrower than its reach. According to the marketplace listing, a user gets all MakeBox tools for GoHighLevel and not only those for AI agents. The listing counts more than 700 actions, spread across contacts, conversations, calendars, deals, workflows, invoices, emails, social posts and more. It also states that one MakeBox plan covers all the tools and all MakeBox plugins for GoHighLevel.